**What can be uploaded to OneSignal from Claude Code**

Three items can be sent to OneSignal directly from Claude Code: an APNs .p8 key from Apple, a service-account JSON for Firebase Cloud Messaging (FCM), or the Site URL for web. Three others come with guided setup instead, namely Safari certificates, the SPF/DKIM/DMARC DNS records for email, and registration of an SMS sender. Both sets fall under the OneSignal plugin's `credentials` skill.